Model IDs on Claude Models on Google Cloud (Anthropic managed), the Anthropic-operated Claude API reached via a Google Cloud project, are identical to the Claude API's model IDs. Two examples are `claude-opus-5-6` and `claude-sonnet-5-6`. A developer writes them exactly that way: no prefix goes in front of the ID, and no `@` date separator appears inside it.